A game studio's localization bot has just told Claude that a string check is underway, and the response that came back was empty, so it was left out of the history. Now the first few findings trickle in while the check keeps going. The developer is tempted to paste them into the block that announced the start.

For async tool calls on the Claude API, that block is the call's first running result, and output doesn't belong in it. When the last `user` message holds that first running result and the new result is also running, the block stays exactly as it is and the new output isn't sent yet. The bot keeps waiting and includes the findings in the call's final result.

If the findings should reach Claude sooner, the bot sends the request again, receives Claude's response, and then delivers them as a late result after that response.